**Q: First time using Claude through Amazon Bedrock. Do I begin by authenticating and creating a client?**

Not yet, because two setup steps come before that:

1. Install and configure the AWS CLI, the AWS command-line tool.
2. Install an SDK.

Authentication and client creation are implementation steps that follow once both of those are done.

This order comes from the evaluation log of the Claude Cookbook guide "Retrieval augmented generation", published July 2, 2024. In that run, the judge model, Claude 3.5 Sonnet, marked a generated answer incorrect because it jumped straight to authentication and client creation and left out installing and configuring the AWS CLI.